**Anthropic's list of outbound IP addresses**

Anthropic provides a list of its outbound IP addresses. Developers of remote MCP servers that people use as connectors in Claude can consult this list when they need to allowlist Anthropic. It applies to two kinds of configuration: conditional access rules and firewall rules. If either kind of rule has to permit Anthropic explicitly, the outbound IP address list is the reference to use.